**Two lessons compared: an oral lesson and a source-heavy lesson**

Anthropic's `k12-lesson-plan-creation` skill applies one output contract to very different lessons, and the resulting packages differ because the contract ties student pages to what students actually do.

| Question | Oral lesson | Source-heavy lesson |
|---|---|---|
| Are there student materials? | Possibly none, as with some K-2 phonics lessons | Possibly student materials plus a separate source packet |
| What prints for a task? | Nothing, when the task is oral or teacher-led | Only the student-facing wording of the task |
| Do other needed pages ship? | Yes, such as cards or a sorting mat | Yes, such as a template |

Student materials are produced only when students hold a printed page. Whether they do follows from the skill that the standard names, and the match runs in both directions. Decoding, spelling and writing skills happen on paper, with students reading and writing real words on a student page. Listening and speaking skills get spoken, pointed, sorted, drawn or circled responses. The lesson's scope statement binds every task that comes after it.

Where a prompt does print, the lesson plan places the teacher's script beside the exact wording students will see. The script points to that prompt, as in "read the story in the box aloud", and does not quote it a second time.

Both lessons must also be classroom-ready, meaning they run on what the teacher already holds. Each Materials item is a shipped page, classroom equipment, or a sourced resource identified by exact title and source, with a link when one could be confirmed. Items harder to obtain are excluded unless the teacher steered toward them.